**`ClaudeOrchestratorSessionsWaiting`**

`ClaudeOrchestratorSessionsWaiting` is a Prometheus alert for Claude Code self-hosted environments, which are in public beta on Team and Enterprise plans. It applies only to on-demand runners, meaning runners that the autoscaling orchestrator starts as cloud sessions queue. The alert has severity `warning` and fires once the number of sessions waiting for a runner has stayed above 0 for 10 minutes. In an environment where some session is always waiting, edit the `> 0` comparison in the alert's expression and raise it above the number of waiting sessions you usually see.